Your Anthropic account team is the contact for Safety Cases in Enterprise Frontier Safeguards (beta), and it can also tell you whether a test Safety Case is available for your organization. Quote the Safety Case's ID so that Anthropic can find the right one; no Transcript is needed. With no Anthropic Human Review, the people at Anthropic who handle a case see limited details, such as its ID, category and any proposed action. Your Transcripts are unreadable to them.